A travel booking bot withdraws its payment tool after checkout and also introduces brand-new airline tools as partners come up in the chat. Its developer, calling the Claude API's Messages API with `claude-opus-5-6`, has been sending two beta headers, assuming each job needs its own.

One header is enough. Mid-conversation tool changes are in beta, and `inline-tools-2026-09-15` covers both styles: defining a tool by value (a full definition inside a `tool_addition` block) and adding or removing tools by reference (naming a tool declared in `tools`). A request that sends it can drop `mid-conversation-tool-changes-2026-07-01`. In the Python SDK, the argument to `client.beta.messages.create` is:

```python
betas=["inline-tools-2026-09-15"],
```

This header works on the Claude API, Claude Platform on AWS, Claude Models on Google Cloud (Anthropic managed) and Microsoft Foundry.